**Checking dependencies on vaults and repositories ahead of a switch**

Two questions are worth asking about a Claude Managed Agents (beta) agent before its tools move onto your own infrastructure. Does it get credentials from a vault as environment variables? Does it count on skills being discovered in a repository? A yes to either means the agent gives something up in a self-hosted sandbox. The two features, environment variable credentials in vaults and repository skill discovery, work only in a cloud environment, where Anthropic runs the sandbox.